A shared request template that fills in the same options for every Claude model can break when it targets Claude Sonnet 5. The symptom is a 400 error in place of a response. One documented cause on this model is a request that sets any of three particular parameters, and the remedy is to remove them from calls to `claude-sonnet-5`. The three are `top_k`, `top_p` and `temperature`.